**Q: After a user leaves and rejoins a session in my macOS Zoom Video SDK app, my callbacks fire twice. What am I forgetting to tear down?**

Look at your event listeners. The Video SDK macOS 5-Minute Preflight Runbook, part of the partner-built Zoom plugin for Claude, says to remove listeners specifically to avoid duplicate callbacks on rejoin. Its cleanup check also tells you to leave or end the session and to release helper and client resources.

That step is titled "Confirm Cleanup + Upgrade Posture", and the upgrade half adds a separate task: re-check SDK version compatibility before deployment updates.